**Decision guide: getting review findings without an interactive session**

Ultrareview is a research preview cloud code review in Claude Code, normally started with `/code-review ultra`. When nobody is sitting in a session, choose among these routes.

**You want GitHub pull requests reviewed automatically.** Choose Code Review. It integrates directly with the repository and leaves findings as inline PR comments, with no CLI step.

**You want a script or CI job to receive the findings.** Choose the `claude ultrareview` subcommand. It launches the review that `/code-review ultra` would launch, waits until the remote work is done, and writes the findings to stdout. Progress goes to stderr so that stdout can be parsed. Authentication and usage credits must be set up just as for the interactive command.

**You want the subcommand's findings on the pull request.** Add `--post`:

```bash
claude ultrareview 1234 --post
```

The result is one plain comment from your own GitHub account, which differs from Code Review's inline comments. The flag works only when the target is a pull request on `github.com`. For any other target, Claude Code ignores it and tells you so. Not posting is the default, `--no-post` states it explicitly, and passing both flags means no post. Both flags need Claude Code v2.1.227 or later.

**You are considering `claude -p '/code-review ultra'`.** Avoid it in scripts. Where ultrareview is available, that command starts the cloud review and exits before the findings arrive. If the review would bill usage credits, it can stop without launching anything.